**Look-alike terms around async tools in Claude Managed Agents**

Several names near this feature are easy to confuse. Async tools in Managed Agents let a session's agent go on working and answer messages while tool calls run.

**Managed Agents async tools versus Messages API async tools.** These are separate features. The question that separates them is who tells the model that a call is still running. In the Messages API it is your code, which also sends the result later. In Managed Agents it is the server, and no call gets more than one result.

**Self-hosted Claude Managed Agents server versus self-hosted sandbox.** The two aren't the same. The self-hosted server is one of the places where async tools should be left off, along with Amazon Bedrock and any model that doesn't support them.

**A disabled field versus a missing field in a response.** Session responses normally carry `async_tools`, and code that receives a session created elsewhere should read it to learn which mode applies. A self-hosted Claude Managed Agents server doesn't return the field at all. In Java, C# and PHP, the SDK throws an error on an attempt to read it from such a server.

**An omitted field versus `null` in a create request.** Leaving `async_tools` out of a session create is valid and equals `{"type": "disabled"}`. An explicit `null` is rejected with a 400.

**Subagent versus advisor.** The session's setting extends to subagents, as it does to the primary thread and workflow-run threads. It doesn't extend to an advisor's thread or to an outcome evaluation's thread.